**Withdrawing the wait tool too early**

A podcast editing assistant runs long audio cleanup jobs. Once every job is done, the developer trims Claude's tool set mid-conversation and withdraws the tool Claude used for waiting. The next Claude Messages API request fails with a 400 error containing:

```text
must leave the wait tool available after its last message
```

With async tools, the wait tool has to be available after the last message for as long as `messages` contain a running result or a late result. This holds even after every call has ended. The finished cleanup jobs left such results in the history, so the requirement still applies.

A mid-conversation tool change takes the tool away in one of two ways. A `tool_removal` block can withdraw it, as here, and a `tool_addition` block adds it back. A `tool_addition` block can also define a custom tool named `wait` that replaces it, which calls for renaming that tool.